# Troubleshooting: "File is covered by a Read deny rule" in Claude Code

**Symptom.** Claude tries to change a file and the tool call fails:

```text
File is covered by a Read deny rule in your permission settings and cannot be edited.
```

That wording belongs to the Edit tool. When the refused tool is Write, the message ends with `and cannot be written`.

**Cause.** The path matches a `Read` deny rule in your permission settings. Edit and Write both change content that Claude has to be able to read back, so Claude Code rejects the call before it accesses the file at all. The refusal also applies when Claude tries to create a new file at a matched path.

**Exception.** `Read` deny rules don't cover the NotebookEdit tool.

**Fix, if Claude should be able to change the file.** Remove the `Read` deny rule, or narrow it so that it no longer matches the path. You can do this in `/permissions` or in your settings.

**Fix, if the file must stay untouched.** Leave the `Read` deny rule in place and add an `Edit` deny rule for the same path. The second rule blocks NotebookEdit as well, which the first rule alone does not.

**Older versions.** The reach of a `Read` deny rule depends on the Claude Code version:

| Version | Behavior |
| :- | :- |
| Before v2.1.208 | Only an `Edit` deny rule blocked edits |
| From v2.1.208, before v2.1.228 | A `Read` deny rule blocked the Edit tool but not Write |
| v2.1.228 and later | A `Read` deny rule blocks both Edit and Write |